**The `web_search` config block of `anthropic_beta_bedrock_agent`**

`tools.agent_toolset_20260401.configs.web_search` is the block that configures the web search tool in `anthropic_beta_bedrock_agent`, the Anthropic Terraform provider's resource for a Managed Agents agent on Amazon Bedrock. It takes five attributes, and every one of them is optional: `allowed_domains`, `blocked_domains`, `enabled`, `permission_policy` and `user_location`. The first two are lists of strings, `enabled` is a Boolean, and the last two are nested attribute objects.

```terraform
web_search = {
  enabled           = true
  allowed_domains   = ["docs.example.com"]
  permission_policy = { always_allow = {} }
  user_location     = { timezone = "America/Los_Angeles" }
}
```